**Q: During a key revocation drill on Claude Enterprise, how would I see the effect in the Compliance API?**

Request the messages of a local session. Local session transcripts, which come from sessions on users' machines, are encrypted with your customer-managed encryption key (CMEK). If that key can't be used, the Compliance API messages endpoint returns 503 Service Unavailable instead of transcript content.

Listing sessions won't show you the effect, because session metadata is still listed while the key is unusable. The pattern to expect is sessions that continue to appear in listings, paired with a 503 when you ask for their messages.